"We blocked outbound traffic, so how did it quote a news site?" asks the developer of a real-estate listing agent that runs on the company's own servers. The agent uses Claude Managed Agents (beta) with a self-hosted sandbox, and it has the web tools, `web_search` and `web_fetch`. Those two tools run on Anthropic's servers, so their requests are outside the company firewall's control and its rules do not limit them.

The control that works is the domain list on each web tool, `allowed_domains` (Java, PHP: `allowedDomains`; C#, Go: `AllowedDomains`). The developer sets an allowlist on both tools. On `web_fetch`, the list holds only the sites the agent needs. On `web_search`, it holds the sites the developer wants results from.